**Evaluation notes: what to watch when a harness moves to Claude Fable 5.1**

These notes guide a team that is comparing models for a bash and text editor harness built on the Claude API. The metric of interest is parallel tool calls, that is, responses in which Claude asks for several tools at once.

*Baseline.* Parallel tool use requires no opt-in. Claude 4 and later models make parallel calls by default when a request benefits from multiple tools, unless `disable_parallel_tool_use: true` is set inside `tool_choice`. Confirm first that the flag is absent from the test requests.

*Where a difference may appear.* Claude Fable 5.1 may issue fewer parallel calls than earlier models. The effect is clearest in long agent loops in which upcoming reads are merely implied. Custom coding agents, bash and text editor harnesses like this one, and computer use all fall in that group. A task such as "fix the failing build" names no files, so it makes a good probe.

*Where none is expected.* Standard function calling on Claude Fable 5.1 is unaffected, so short lookup tests will not reveal the behavior.

*Response.* For the agent loop, add a prompt instruction that tells Claude Fable 5.1 to batch independent tool calls, then measure again.

*Related general prompt.* Separately, the stronger `<use_parallel_tool_calls>` system prompt for Claude 4 and later models illustrates parallel work with examples that resemble this harness's tasks. Its middle section reads:

```text
For example, when reading 3 files, run 3 tool calls in parallel to read all 3 files into context at the same time. When running multiple read-only commands like `ls` or `list_dir`, always run all of the commands in parallel.
```

The command example covers read-only commands, and the block as a whole concerns independent operations.